**Handover letter: what I learned about the `multiagent` setting**

Tomás,

You are taking over our release-planning agent on Claude Managed Agents, so here are my notes on its `multiagent` setting, which is part of the agent config.

The request that started this came from the planners. They wanted the session to be able to check with another model partway through a turn. The feature for that is the advisor, and the entry that turns it on sits inside `multiagent`:

```
advisor: {type: "enabled", model}
```

Here `model` stands for the model that acts as advisor.

Two details caught me out. First, delivery from the advisor is not always plaintext. It can also be redacted, so check any tooling you build against both possibilities. Second, the advisor brings its own threads, known as consultation threads, and you will meet that term when you work with the feature.

The planners have also asked about dynamic workflows, where the agent runs many agents in phases in the background. The switch follows the same pattern as the advisor's, in the same object and with the same `"enabled"` value:

```
workflows: {type: "enabled"}
```

So the pattern to remember is that `advisor` and `workflows` are both keys of `multiagent`, each activated with `type: "enabled"`.

You may hear that an agent has to choose between a roster of agents and workflows. It does not. A roster and the `workflows` setting can be combined.

One operational point: change the existing agent with `POST /v1/agents/{id}` and don't create a new one. If the agent is managed with `ant apply`, edit its file and re-run the command. An update that changes the agent makes a new version, and running sessions keep the version they pinned.

Good luck,
Ingrid